Processing has finished on a Message Batch (Messages API requests sent to the Claude API as one array) when its `processing_status` equals `'ended'`. From then on the output is accessible entry by entry. In the Anthropic TypeScript SDK, the loop checks `entry.result.type` against `"succeeded"` before touching `entry.result.message.content`. The entries come from `client.messages.batches.results()`, called with the `id` of the `batch` object that `client.messages.batches.create()` returned:

```typescript
// once processing_status === 'ended'
const results = await client.messages.batches.results(batch.id);
for await (const entry of results) {
  if (entry.result.type === "succeeded") {
    console.log(entry.result.message.content);
  }
}
```